How long the Claude for Office add-in keeps per-user config from a bootstrap endpoint (the service it calls at startup) depends on one optional field. With no expiry in the response, the config stays in use until the taskpane, where the add-in runs, reloads. With an expiry, the add-in fetches again ahead of that moment. The expiry is an epoch timestamp whose unit, seconds or milliseconds, is detected automatically, and the field is named `bootstrap_expires_at`.